# Planning memo: Claude Tag across a product launch

**Purpose.** Four groups share this launch: the project lead, engineering, analysts and marketing. Claude Tag, which is Claude in Slack, has a use case for each. The memo records what each group gets and which connections (tools an admin links for a channel) have to be in place.

**Project lead.** In the project channel, Claude can post standing status digests and follow up when a sign-off stalls. PMs, leads and anyone running such a channel can start at once, because no connection is required. Linking an issue tracker is optional.

**Engineering.** For launch bugs, Claude reproduces the problem, opens a draft PR and stays with CI until it turns green. This cannot begin until GitHub is connected. Datadog and Sentry may be added but are not prerequisites.

**Analysts.** Claude runs queries against the warehouse and sends back charts, provided BigQuery, Snowflake or Redshift is connected. In the meantime, charts drawn solely from Slack history are possible with nothing linked.

**Marketing.** Claude answers policy questions from the team's docs, drafts from campaign threads, checks lead state and posts a metrics digest each week. Requirements differ from recipe to recipe: HubSpot or Salesforce, together with Google Drive, Notion or Confluence, and BigQuery or Snowflake for the digest.

**A detail to check.** The two warehouse lists are not identical. Redshift is an option for analysts' data questions, whereas the marketing metrics digest names only BigQuery or Snowflake.

| Group | Required connection |
| :- | :- |
| Project lead | None |
| Engineering | GitHub |
| Analysts | BigQuery, Snowflake or Redshift (none for Slack-history charts) |
| Marketing | Varies by recipe |